# Self-Test: True or False on Context Editing

These statements concern context editing, a beta Claude API feature enabled with the `context-management-2025-06-27` header. Its strategies go in the `edits` array of `context_management`: `clear_tool_uses_20250919` clears old tool results, and `clear_thinking_20251015` clears thinking blocks from earlier turns.

**1. An edit containing only `"type": "clear_tool_uses_20250919"` is incomplete.**
False. The remaining options take defaults: activation above 100,000 input tokens, the 3 newest tool use/result pairs kept, no `clear_at_least` floor, no excluded tools, and `clear_tool_inputs` set to `false` so that call parameters stay.

**2. If `clear_at_least` asks for 5,000 tokens and only 3,000 can be cleared, the API clears the 3,000.**
False. When the minimum can't be reached, the strategy isn't applied. The option exists to decide whether clearing is worth breaking the prompt cache.

**3. Listing a tool in `exclude_tools` protects its results and its tool uses.**
True. Neither is ever cleared for a tool named in that list, which makes the option useful for preserving important context.

**4. A low `trigger` combined with a small `keep` can remove a tool call that was answered with `status: "running"`.**
False. None of the five options clears such a call, and none clears its results.

**5. Two strategies may be listed in either order.**
False. With multiple strategies, `clear_thinking_20251015` must be the first element:

```python
context_management={
    "edits": [
        {"type": "clear_thinking_20251015"},
        {"type": "clear_tool_uses_20250919"},
    ]
}
```

**6. A team that never sets `exclude_tools` has at least some tools protected by name.**
False. The default is none, so any protection by tool name has to be requested.